**I never see any reasoning in Claude Code's output, so I assume extended thinking is off. How do I enable it?**

It's already enabled. Extended thinking, the reasoning Claude does while working on your request, is on by default in Claude Code. You don't see it because the normal view hides it. Press Ctrl+O to switch to the verbose transcript if you want to read the reasoning.

To change how deeply Claude thinks, use this command to dial the depth up or down:

```
/effort
```

Extended thinking adds latency. That extra wait is worth it for tricky debugging or architecture decisions.